The tokenizer in Claude Haiku 5.5 is the newer one shared with Claude 4.7 and later models. With it, a given text counts as approximately 30 percent more tokens than on Claude Haiku 4.5, with the exact increase depending on the content. Developers migrating to Claude Haiku 5.5 should recount their prompts and revisit both their `max_tokens` values and their cost estimates.